The connection drops just after an agent's tool call stopped to wait for approval, and your Go client comes back to the Claude Managed Agents session. Reconnecting cleared nothing. While going through the history from `client.Beta.Sessions.Events.ListAutoPaging`, look for a call that was waiting for a decision and has no confirmation and no result, then allow or deny it the way the normal stream loop would. Paused calls on the live stream get the same treatment. A call in this state is known as an `ask`.